**The Multi-group spend limit setting**

Multi-group spend limit is a Claude Enterprise setting located under Spending defaults. It decides whether the higher or the lower limit applies when a user belongs to several groups that have different spend limits. The seat-type default limit is included in this comparison along with the group limits. An individual limit set on the user still overrides group limits.